# How the Claude Compliance API records a workspace's life

The Claude Compliance API lists a tenant's activities through `GET /v1/compliance/activities`. The tenant is the caller's parent organization, or the organization itself when it has no parent. Several activity types describe what happens to a workspace from creation to archiving.

Creation produces a `platform_workspace_created` activity. Its optional `source` field explains where the workspace came from: the value is `claude_code_sign_in` when the workspace was created automatically because the actor signed in to Claude Code, and the field is absent otherwise. The schema also lists `unspecified` as a value. A second optional field, `tag_count`, gives the number of tags the workspace had at creation. Only the count is available, because tag keys and tag values are never recorded.

A later update to the workspace appears as `platform_workspace_updated`, whose object is named `PlatformWorkspaceUpdated`.

Archiving is recorded as `platform_workspace_archived`, and it is also one of the ways External Storage (storage whose bucket receives the prompts and completions Anthropic retains from the workspace) becomes detached. The activity `platform_workspace_external_storage_detached` covers three causes: an update that cleared the workspace's storage, an update that changed it, or the archiving of the workspace. It identifies the storage in `external_storage_id` and the workspace in `workspace_id`.

The activity objects for workspace External Storage, data retention, members and rate limits share a common frame. Every one of them includes an `actor` and a `workspace_id` string, and every one may include `type`, `id`, `created_at`, `organization_id` and `organization_uuid`. The fields particular to each activity, such as `external_storage_id`, sit alongside these.